The Strengths section of the battlecard in the competitive-brief skill of Anthropic's marketing plugin is headed "Strengths (Be Honest)." On this one-page competitor reference, it covers where the competitor genuinely competes well, what customers like about it according to reviews, and the features or capabilities where it leads. The Weaknesses section that follows covers consistent customer complaints drawn from reviews, technical limitations, gaps in the competitor's offering, and areas where customers report dissatisfaction.